Cleaning up after a first Claude Platform configuration, with its agent and its environment, takes an edit, an apply and then a destroy:

```bash
terraform apply
terraform destroy
```

Going straight to the destroy command ends in an error, because the beta Anthropic Terraform provider protects resources from deletion by default. The edit that turns the protection off is `deletion_protection = false`, added to both resource blocks before the apply.